`aud_tenant` selects the account that a token is issued for when customers can have several accounts on your service. With Claude Managed Agents workload authorization grants (agent-identity JWTs, in beta by request), you give each account an identifier such as `acme-prod`, and the customer sets it as `aud_tenant`. If your authorization server uses it, reject any grant that omits it, check that the account belongs to the customer identified by `iss`, and issue the token for that account.